**Analytics note: reading the Linked billing approval funnel**

Our dashboard records when a customer leaves for the Linked billing approval page and when the browser comes back. Linked billing is the Claude Platform OAuth feature, currently in beta, that bills an app's Claude usage to the customer's Claude organization. Approval, spend caps and unlinking live on Anthropic's pages instead of in our product, so engineers have to plan around what the app can't see, and product and support staff have to be able to explain those steps.

**What lies between the two events.** On `auth.claude.com`, the person picks the organization to link, reads how billing works, enters or skips a monthly spend limit, and finally reviews what the app can do, cap included, before clicking **Link and authorize**. Each screen carries our app's name and a **Cancel** button, so a person can leave at any step.

**Why paths differ in length.** Someone with exactly one Claude Platform organization never gets **Select an organization**; an organization holding only a Claude subscription isn't counted. Someone with several can get it even if just one is able to link, and the ones that can't link are then listed as well. The page can also ask a person who is already signed in to Claude to sign in again.

**How to label failed returns.** Don't chart `access_denied` as "user cancelled". Clicking **Cancel** produces it when the browser comes back, with no connection made. So does a person who goes back after being offered nothing, because they lack the Admin or Billing role in any organization eligible to link. The error has further causes too, so "not linked" is the accurate label.